**Q: My old lab always just dropped any cell under 500 genes, and it was simple. Why does the single-cell-rna-qc skill in Anthropic's bio-research plugin prefer something else?**

The skill's scverse QC guidelines cite "remove cells with <500 genes" as an example of a fixed threshold and give four reasons such thresholds fail. Different protocols yield different ranges, different tissues have different characteristics, different species have different gene counts, and fixed thresholds are arbitrary and not data-driven. The guidelines favor filtering based on the Median Absolute Deviation (MAD) instead. MAD is robust to outliers, and it adapts to the dataset being filtered.